**An environment that defines the key variable with no value (Ruby)**

Take a container that declares `ANTHROPIC_API_KEY` as an empty string and supplies a real `ANTHROPIC_AUTH_TOKEN`. Older Anthropic Ruby SDK versions stopped at the empty key, so the token and every later option stayed hidden. The release for Claude API version `2026-10-21` treats either variable as unset when it is empty and picks the token here. The sequence itself is unchanged: key, token, `ANTHROPIC_PROFILE`, workload identity federation variables, then the active profile on disk. It applies when `Anthropic::Client.new` receives no credential.